A museum audio-guide startup noticed that its agent kept the scholarly tone it began with, even after a visitor tapped "I'm here with kids." The developer's workaround was to end the conversation and open a fresh one with different instructions, which threw away the tour so far.

Claude Managed Agents (beta) lets the tour continue. Send the running session a `system.message` event, which gives the agent privileged system-level context. It is meant for guidance that changes mid-session: a different persona, revised constraints, or context the application fetched at runtime. In the Python SDK:

```python
client.beta.sessions.events.send(
    session.id,
    events=[
        {
            "type": "system.message",
            "content": [
                {"type": "text", "text": "Speak as a playful guide for children."},
            ],
        },
    ],
)
```

The event works only when the agent's model supports `system.message`. If the agent's primary model lacks that support, the API rejects the event with a `model_does_not_support_mid_conversation_system` validation error.